A retail chain has acquired a smaller brand, and an engineer wants one Terraform run to hook the new Slack workspace up to Claude. Searching the Anthropic provider, he spots `anthropic_workspace` and assumes it does the job.

That resource is unrelated. It manages a Claude Platform workspace and has nothing to do with Slack or Claude Tag, the Slack feature whose API is in beta for Claude Enterprise organizations only.

No Terraform resource connects a Slack workspace, and none creates a Claude Tag Bundle. He can do both in claude.ai. Terraform takes over from there: `anthropic_beta_claude_tag_slack_workspace` manages the workspace's settings, and `anthropic_beta_claude_tag_bundle_target` attaches an existing Bundle to a channel or workspace.